A museum's education assistant remembers making a field trip form in Jotform but has forgotten its title. Once she locates it, she wants to click through it as a teacher would.

In the Form Creator plugin for Claude, these are two jobs handled by two skills. The marketplace listing says `list-forms` finds or lists the user's forms by name, topic or date, or answers which forms they have. Asking for forms about field trips is a search by topic, so it belongs there.

The second step goes to `display-form`, which shows an existing form so the user can see or try it. It applies when someone asks to see, show, open, preview or view a specific form. The listing notes that `display-form` is not for finding or listing forms or for sharing a form's link.